**`data` and `next_page` in the List Spend Limit Increase Requests response**

`data` and `next_page` are the two top-level fields returned by the Claude API endpoint `GET /v1/organizations/spend_limit_increase_requests`. `data` is an array of `SpendLimitIncreaseRequest` objects, each representing one request. `next_page` is either a string or null. The shape looks like this, with most of the request's fields trimmed away:

```json
{
  "data": [
    { "id": "id", "type": "spend_limit_increase_request" }
  ],
  "next_page": "next_page"
}
```